**Two guardrail checks on a merchant change**

A change proposed by the hosted merchant agent in anthropics/commerce-agents meets guardrails twice: once at staging and again at apply. Staging-time checks happen in the backend, with `ChangeLedger` from `merchant_agent.changes`, while `merchant_agent.gates` supplies the other check, `check_apply_change`. Readers who want to know exactly what the executor enforces are pointed to `docs/safety.md`. This arrangement is how guardrails work in the repository's merchant-mcp-server.